**Q: Ten infringing uploads on one platform. Ten notices? And what evidence do I gather?**

One notice can cover multiple URLs as long as they all come from the same service, according to the takedown skill in Anthropic's claude-for-legal ip-legal plugin. Step 2 of its send mode, which drafts a DMCA §512(c)(3) notice, collects four items. The first is the platform or service provider, such as YouTube, Twitter/X, GitHub, Reddit, Amazon or a web host. The second is specific permalinks to the infringing material. The third is a description of the material and how it infringes: verbatim copy, substantially similar, or derivative. The last is screenshots or other evidence, preserved with the timestamp and URL visible.